**I wanted to be explicit, so I added `agent_identity.actor.enabled` to our settings file even though we haven't set up agent tokens. Harmless, right? This is self-hosted Claude Managed Agents.**

Not harmless: any agent identity setting turns the feature on, including that one and `agent_identity.direct.audiences`. Once it's on, the server needs two things.

The first is `agent_identity.issuer`, an `https://` URL with no default. Agent tokens carry it as their `iss` claim.

The second is exactly one location for the key that signs the tokens: `key_file`, `key_secret`, or `kms_key`, all under `agent_identity`.

Either supply the issuer and one key location, or take the line out until you're ready to set up agent tokens.